**My agent waits on builds that take about 20 minutes. Can I ask the Claude API to hold its message thread that long?**

No such setting exists. In the message threads beta, the API decides how long to keep a thread each time it stores a response, and developers have no control over that value. Sometimes the time is longer than the 5 minutes you should plan for, never more than 1 hour, and it can differ from one response to the next.

A thread may therefore survive one build and be gone after another. Design for the gap: when the build finishes, send the continue request, and on a 404 with `thread_not_found`, replay the full conversation, `system` and `tools` in a new create request.